Sofia's script loops over her group's business units and fetches Plugin release histories, using a `read:org_audit` key created for all of the parent organization's linked organizations. One unit returns a 400 and another returns a 404, and she needs to tell the causes apart.

On List Plugin Versions (`GET /v1/organizations/plugins/{plugin_id}/versions`) in Anthropic's Plugins API, the status code points at the `organization_id` query parameter in different ways. A 400 comes back when the value is neither a UUID nor an `org_`-prefixed ID, as happens if a unit's name was pasted in. A 404 comes back when the organization is not a child of the key's parent, or when the Plugins API is not available there.

For the 404, Sofia should check the organization's type. The API serves only Claude Enterprise organizations, and excludes Claude Platform (Claude Console) organizations and those with HIPAA readiness enabled.